**Q: How do I tell from Terraform whether a Bedrock memory store has been archived, and does archiving count as a change to it?**

Check `archived_at` on the `anthropic_beta_bedrock_memory_store` data source, part of the Anthropic Terraform provider (public beta). It records when the memory store, a named container for agent memories on Amazon Bedrock, was archived, and it is null if the store hasn't been.

The data source has two more read-only timestamps. `created_at` is when the store was created, and `updated_at` is when it was last changed. Archiving the store does set `updated_at` as well, but only the first time. All three attributes are Strings.